The Meeting SDK Unreal Guide in the partner-built Zoom plugin for Claude advises treating the docs for the Zoom Meeting SDK's Unreal Engine wrapper as "mapping docs". After consulting them, a developer is told to cross-check behavior against the Meeting SDK Windows/native references, which supply the base semantics. This is the third and last step of the guide's practical guidance.